**Q: We've been sending `thinking-binding-controls-2026-08-01` for a week. Doesn't that data already show what preserved-thinking enforcement will cost us?**

It shows where the edits are, but that beta header alone does not enable enforcement or alter what the model receives. In the Claude Messages API, the per-request opt-in is the field `thinking.block_binding.prefix_mismatch_behavior`. To measure the cost of enforcement, meaning what happens once thinking blocks that no longer match their earlier conversation are acted on, set that field alongside the header on a test slice:

```json
"thinking": {"type": "adaptive", "block_binding": {"prefix_mismatch_behavior": "drop_block"}}
```

Only requests that carry the field are opted in, so set it on each request you want measured.